The assistant-ui × Claude Managed Agents quickstart, a Next.js chat app in the anthropics/claude-quickstarts repository, has three version requirements. It needs Node 22+, `@anthropic-ai/sdk` 1.0 or later, and `@assistant-ui/react` 0.14.27 or later. The minimum for `@assistant-ui/react` is tied to two features the app uses: the `defineToolkit`/`Tools` API, and approvals on `useExternalStoreRuntime`.